The draft configuration for a gardening-advice newsletter generator reads `openTelemetry: { contentMode: "content" }`, written from memory by someone who recalled the setting's name but not its position. In the Anthropic TypeScript SDK, the tracing content mode sits one level deeper. It goes under `traces`, which is itself inside the `openTelemetry` option of the client constructor:

```typescript
import Anthropic from "@anthropic-ai/sdk";

const client = new Anthropic({
  openTelemetry: { traces: { contentMode: "content" } },
});
```

The full path is therefore `openTelemetry.traces.contentMode`. When the newsletter generator also supplies its own OpenTelemetry tracer provider, `tracerProvider` is a sibling of `traces`, directly under `openTelemetry`:

```typescript
const client = new Anthropic({
  openTelemetry: { tracerProvider: provider, traces: { contentMode: "content" } },
});
```

Both forms set the mode to `"content"` for that client.